What should go inside the parentheses: the path, the filename, or something else? A developer building a car-rental kiosk in Java has uploaded the fleet guide PDF and first tries to point the message at `/path/to/fleet-guide.pdf`.

A message refers to a file uploaded through the Claude Files API by its ID. In the Java SDK, `.fileSource(...)` on `DocumentBlockParam.builder()` takes that ID, which comes from `id()` on the `FileMetadata` returned by the upload. `DocumentBlockParam` is imported from the `messages` package, while the upload types come from `files`:

```java
import com.anthropic.models.files.FileMetadata;
import com.anthropic.models.files.FileUploadParams;
import com.anthropic.models.messages.DocumentBlockParam;
import java.nio.file.Paths;

FileMetadata guide = client.files().upload(
    FileUploadParams.builder()
        .file(Paths.get("/path/to/fleet-guide.pdf"))
        .build());

DocumentBlockParam doc = DocumentBlockParam.builder()
    .fileSource(guide.id())
    .build();
```

The path appears only in the upload. Using `client.files()` with no beta header requires SDK 2.56.0 or later, and a message fails if the ID belongs to an expired file.